For months, a newsletter editor checked every date and name that Claude gave her and rarely found a problem. Gradually she stopped checking. Then a reader wrote in to point out a wrong figure that had looked perfectly reasonable on the page.

The editor met a hallucination, an error in which an AI model makes something up. Hallucinations are hard to anticipate and hard to catch, because the wrong answer often looks exactly like it could be the right one. Anthropic has put a lot of work into reducing them in Claude, and that progress carries a risk: as hallucinations become rarer, people often don't bother to check the AI's work. A long run of correct answers does not mean the next one is correct. The editor should go back to double-checking specific numbers, dates and citations before she publishes.